A marketing platform's agent drafts campaigns, and a person approves each email send. The developer's code shows approval prompts only after the session reports that it has gone idle. In some sessions the prompt never appears, and the send request sits unanswered.

Those are Claude Managed Agents (beta) sessions with async tools. Ordinarily, a session that has a waiting call and nothing else to do emits `session.status_idle` with `stop_reason.type` set to `requires_action`. With async tools, the agent's other work can continue during the wait, and that event might never come.

The fix is to trigger the prompt from the tool-use event itself: `agent.tool_use`, `agent.mcp_tool_use` or `agent.custom_tool_use`. When one arrives with `evaluated_permission` equal to `"ask"`, the application answers it with a `user.tool_confirmation` that passes that event's ID as `tool_use_id` and sets `result` to `"allow"` or `"deny"`.